**Q: I put a clock in my Claude Code status line and it freezes whenever I stop working. The git info also goes stale while my background subagents are running. How do I keep it fresh?**

By default the status line command runs only on events, so it doesn't update on a timer. Add the optional `refreshInterval` field to the `statusLine` setting. It re-runs your command every N seconds in addition to the event-driven updates, and the minimum value is `1`:

```json
{
  "statusLine": {
    "type": "command",
    "command": "~/.claude/statusline.sh",
    "refreshInterval": 5
  }
}
```

Both of your cases are what the field is meant for: time-based data such as a clock, and git state that background subagents change while the main session is idle. Leave it unset if event-only updates are enough.